**Q: My MCP client keeps calling Claude until it stops asking for tools. Do I really need a limit on that? Surely it ends on its own.**

Add a limit. A Model Context Protocol (MCP) client that loops over tool calls should cap the number of tool-use turns, so that a single query cannot loop indefinitely. A tool-use turn is one round in which Claude requests tools and the client runs them and returns the results.

The Ruby client in the "Build an MCP client" tutorial holds its cap in the `MAX_TOOL_TURNS` constant and loops at most that many times per query. If the cap is hit while Claude is still requesting tools, the client returns the text gathered so far and appends a note such as `[Stopped after 10 tool-use turns]`.